**Q: Claude asked to `view` my file and then stopped. I thought Anthropic's servers opened it. What am I supposed to do next?**

Your application reads the file, because the text editor tool (`str_replace_based_edit_tool`) runs client-side. Then it sends another Messages API request with the same `tools`, the original user message, the assistant turn containing the `tool_use` block, and a `user` message with a `tool_result` block. The result's `tool_use_id` repeats the `id` of Claude's call. In Python:

```python
client = anthropic.Anthropic()

with open("primes.py") as f:
    file_contents = f.read()

response = client.messages.create(
    model="claude-opus-5-6",
    max_tokens=1024,
    tools=[{"type": "text_editor_20250728", "name": "str_replace_based_edit_tool"}],
    messages=[
        {"role": "user", "content": "There's a syntax error in my primes.py file. Can you help me fix it?"},
        {
            "role": "assistant",
            "content": [
                {
                    "type": "tool_use",
                    "id": "toolu_01AbCdEfGhIjKlMnOpQrStU",
                    "name": "str_replace_based_edit_tool",
                    "input": {"command": "view", "path": "primes.py"},
                }
            ],
        },
        {
            "role": "user",
            "content": [
                {
                    "type": "tool_result",
                    "tool_use_id": "toolu_01AbCdEfGhIjKlMnOpQrStU",
                    "content": file_contents,
                }
            ],
        },
    ],
)
```